**When would an advisor-enabled Claude call ever need a second request from my app?**

*I'm sketching the client logic and want to know which cases to cover.*

Only one case needs it: a turn that pauses mid-call, which you resume with a follow-up request.

Otherwise the advisor tool (beta) adds nothing to your side of the exchange. You send one `/v1/messages` request and receive one response. The executor model (the one doing the task) calls the advisor, Anthropic runs the advisor model server-side, the advice returns to the executor, and the executor keeps generating, all within that single request. The consultation costs your application no extra round trips, so your client handles the usual request and response and has a path for resuming a paused turn.